**The ngrok plugin for Claude only deals with endpoints on my laptop, right? And can it start a tunnel for me?**

It is not limited to a laptop. The ngrok plugin's listing in the Claude marketplace says it works with endpoints in four places: a laptop, servers, Kubernetes and device fleets. Starting tunnels comes with a condition, which the listing states this way: "In Claude Code it can also start tunnels from your machine." That ability is tied to Claude Code specifically, and the tunnels start from the user's own machine. A developer who wants Claude to open a tunnel from a laptop would therefore use the ngrok plugin in Claude Code.